At three in the morning, a junior engineer named Wei gets a critical page saying that too few of the company's Claude Code session machines are left. He isn't sure whether to begin with the cluster or with the monitoring system.

The page comes from `ClaudeRunnersBelowFloor`, a Prometheus alert for fixed fleets in a Claude Code self-hosted environment, which is in public beta on Team and Enterprise plans. It fires when fewer registered, scraped runners than the floor remain for 10 minutes. Runners are the processes that execute cloud sessions on the company's hosts. The alert's summary gives the order of work:

```yaml
summary: "Runners registered and scraped: {{ $value }}, below the floor. Check the runner workloads first, then the scrape targets if all are running."
```

Wei looks at the runner workloads first. If every runner is running, he moves on to the Prometheus scrape targets, because the alert counts only runners that are both registered and scraped.